# The Model Context Protocol: One Connection Layer for Many Systems

An AI assistant is often asked about information that lives somewhere else, such as a content repository, a business tool, a database or a development environment. The Model Context Protocol (MCP) is an open standard for connecting assistants to these external systems. Anthropic's guide "Skills explained" (March 5, 2026) describes it as a universal connection layer between AI applications and the tools and data sources that people already have.

## Architecture

MCP has two roles. Servers expose data and capabilities, and clients connect to those servers. Claude is one such client. Because the connection is standardized, a developer builds against a single protocol instead of writing a custom integration for every data source.

## When the guide recommends MCP

Four kinds of need point to MCP:

1. **External data.** Claude has to reach Google Drive, Slack, GitHub or databases.
2. **Business tools.** The work involves CRM systems or project management platforms.
3. **Development environments.** Claude needs local files, IDEs or version control.
4. **Custom systems.** An organization wants Claude integrated with its proprietary tools and data sources.

## An illustration

The guide's example is a company that connects Claude to its Google Drive through MCP. Once the link is in place, Claude can search documents, read files and reference internal knowledge, and nobody has to upload anything manually. The connection persists and updates automatically.